Literature Context is one part of the Critical Analysis page of the Problem Ideation Document, the 2-page output of the Intuition Pumps skill in Anthropic's bio-research plugin. It contains three things: 3-5 key papers that inform or relate to the work, the degree of competition rated low, medium or high, and the user's edge or advantage.